A column labelled only "WO" could hold either a production record or a maintenance repair ticket, since maintenance systems use the term "work order" too. The two kinds are numbered separately, and a join between them yields nonsense. For that reason, bare "work order" and "WO" are ruled out in outputs and column names in favour of the full terms "production work order" and "maintenance work order." The rule comes from `join-keys.md` in Claude for Manufacturing's `data-consolidate` skill.